**We moved our OTel collector and put a 301 on the old URL, figuring the Claude API exporter would follow it like most HTTP clients. Now the destination is disabled. What happened?**

The 301 disabled it. When the Claude API delivers spans to a telemetry destination, it never follows redirects. A single 3xx answer from the endpoint disables the destination at once, with no waiting period like the one for sustained delivery failures. The destination's state then reads:

```json
{
  "state": {
    "type": "disabled",
    "reason": { "type": "redirect" }
  }
}
```

The URL that the API posts to has to accept the delivery without redirecting. While the destination stays disabled, the API delivers nothing to it, and spans produced in the meantime aren't sent later.